**Q: Building an internal help bot on Claude Managed Agents. Employees ask it stuff all day. Rubric per question, or what?**

No rubric per answer. Kick the session off with `user.message`. That event is the right opener in three cases:

- The session is conversational, such as a chat surface or a person steering the agent.
- The agent answers a stream of questions or requests, which describes your bot.
- The run changes records in outside systems, such as tickets, rather than producing an artifact.

The other opener, `user.define_outcome` plus a rubric, is the default when a job yields one checkable deliverable that the harness can grade and iterate on. A help bot has no single deliverable. Each session takes one kickoff or the other, never both.